Tens to hundreds of subagents can run in parallel inside one Claude Code session, coordinated by an orchestration script that Claude writes itself. Anthropic states that the results are checked before the user sees any of them. This way of fanning a big job out across many subagents is called dynamic workflows, and Anthropic's May 28, 2026 changelog lists it as a research preview for Max, Team, and Enterprise plans.